**Does the path start at the wrapper or at the item?**

A Claude API list response wraps its items in a pagination envelope, which raises the question of where a filter begins. In the `ant` CLI it begins at the item, unless `--format raw` is set, in which case the envelope is the target. That is how a line like this one, for a beta agent, comes about:

```jsonl
{"id": "agent_011CYixHhtUP...", "name": "Coding Assistant", "model": "claude-opus-5-6"}
```

It results from the GJSON expression `{id,name,model}` evaluated per agent by `--transform`, in `ant beta:agents list --transform "{id,name,model}" --format jsonl`.